**Get Token Usage Over Time (Claude API)**

"Get Token Usage Over Time" is an endpoint of the Claude API that returns token usage over time across a date range. It uses the GET method at this path:

```
GET /v1/organizations/analytics/usage_report
```

Anthropic documents it on the Usage Report page, which belongs to the beta organization analytics part of the API reference. The endpoint's description there begins with the label [Legacy].